Correlating a sensor reading with an inspection result depends on both systems keeping the same time, so Anthropic's Claude for Manufacturing plugin verifies clock agreement before merging records and declines to correlate when the clocks differ. The timeline it builds joins sensor history, inspection measurements, maintenance records and earlier tickets. From there it calculates control charts and clustering, ranks possible causes with opposing as well as supporting evidence, and proposes the least expensive deciding test. A question such as "why did this happen?" goes to the skill behind this, `root-cause-capa`.